**`execution_identity.aws_role` in `anthropic_beta_bedrock_agent`**

`execution_identity` is a required block of `anthropic_beta_bedrock_agent`, the resource in the Anthropic Terraform provider (public beta) that defines a Managed Agents agent on Amazon Bedrock. The block has one required nested attribute, `aws_role`. Inside `aws_role`, the string `role_arn` is listed as optional and holds the ARN of the IAM role. That ARN can be at most 2048 characters long.

```terraform
execution_identity = {
  aws_role = { role_arn = "arn:aws:iam::111122223333:role/ExampleAgentRole" }
}
```